**Q: Where does the Kotlin MCP weather example get its data, and how is the HTTP client configured?**

The data comes from the National Weather Service API at `https://api.weather.gov`. The Kotlin Model Context Protocol (MCP) weather server tutorial queries it with a Ktor 3.2.3 client on the CIO engine:

```kotlin
val httpClient = HttpClient(CIO) {
    defaultRequest {
        url("https://api.weather.gov")
        headers {
            append("Accept", "application/geo+json")
            append("User-Agent", "WeatherApiClient/1.0")
        }
        contentType(ContentType.Application.Json)
    }
    install(ContentNegotiation) {
        json(Json { ignoreUnknownKeys = true })
    }
}
```

The `defaultRequest` block sets the base URL, two headers (`Accept: application/geo+json` and `User-Agent: WeatherApiClient/1.0`) and a JSON content type. `ContentNegotiation` is installed with a `Json` configuration that has `ignoreUnknownKeys = true`.